**`max_buffer_size` in the Python Agent SDK**

`max_buffer_size` is the longest single message that the Claude Agent SDK for Python accepts from the Claude Code CLI, measured in characters. It is an `int | None` field of `ClaudeAgentOptions`. The default, `None`, uses a limit of 1,048,576. Any message longer than the limit raises `CLIJSONDecodeError`.

```python
from claude_agent_sdk import ClaudeAgentOptions

options = ClaudeAgentOptions(max_buffer_size=2_097_152)
```